# Worked Example: Checking Several Organizations from Tenant Readiness

Dana is a tenant administrator for a Claude for Government tenant with two active organizations, Permits and Parks, and one deactivated organization, Archives. Parks users say they can't use Claude, and a colleague has asked for Archives to be brought back.

**Reading the card.** Dana opens **Settings > Readiness** in the tenant admin portal. Because the tenant has more than one active organization, a card lists them individually. Permits is marked **Ready**. Parks is shown with the step that blocks it. Had Permits been the only active organization, its checks would have appeared in the same list as the tenant-level checks.

**Fixing Parks.** She expands the Parks row, and that organization's full checklist loads inline. The steps match those on the organization Readiness page. Dana happens to be viewing Permits in the organization admin portal, but that makes no difference here. Any button she clicks in the expanded row acts on Parks, the organization whose row she opened, and not on the one she is currently viewing in the organization admin portal.

**Looking at Archives.** Deactivated organizations also appear on this page, with their reactivation status. The billing account for Archives is retired. An organization in that position must be assigned a new billing account by Anthropic before it can be reactivated.

**Handing off.** Reactivating an organization is something only Anthropic can do, as is adding credits. Dana contacts her Anthropic representative and asks for two things in order: a new billing account for Archives, and then its reactivation.